Two categories of program are out of reach for the Claude API's bash tool, which runs Claude's requested commands in a shell owned by the developer's application. The first is interactive commands: `vim`, `less`, password prompts, and anything else that waits for input on stdin. The second is GUI applications, since the session is command-line only. A command that waits for input never completes and blocks the session, which is why each command should be given a deadline.